`directoryRead` is a capability setting in SEP-2640, the Model Context Protocol (MCP) Skills Extension created 2026-04-23. It gates `resources/directory/read`, the optional method that lists the direct children of a directory resource. The gate is additional to declaring the extension itself, which by contrast is enough for `skills/list` and `skills/get`. A server that does not declare `directoryRead` never receives a `resources/directory/read` call.